**For letting Claude click around a desktop and a browser, is there any gain in the predefined tools over a schema I design myself?**

There is. Desktop control, browser control, shell commands and file editing are standard development operations, and Claude Platform covers them with Anthropic-schema client tools: `computer`, `browser`, `bash` and `text_editor`. Anthropic publishes these schemas and they are trained-in, so Claude calls them more reliably, and recovers from errors more gracefully, than it would with a custom tool doing the same thing.

What you don't get is hosted execution. These remain client tools: the Claude API response holds a `tool_use` block, your application performs the click, command or edit, and you report the outcome in a `tool_result` block.